# Worked example: reviewing a React Native Zoom Video SDK plan

A developer drafts this plan for a React Native app that uses the Zoom Video SDK: call `initSdk`, sign a JWT token (JSON Web Token) inside the app, call `joinSession(joinConfig)`, call `addListener(EventType...)`, run helper operations, and stop after `leaveSession`.

A reviewer compares the draft with the lifecycle workflow page in the video-sdk skill of the Zoom plugin, a partner-built Claude plugin in Anthropic's knowledge-work-plugins GitHub repository. That page recommends six steps for React Native Video SDK integrations:

1. Initialize provider/SDK config.
2. Register SDK event listeners.
3. Join session using backend-signed JWT token.
4. Drive media/features via helpers.
5. React to event callbacks for UI/session state.
6. Leave session and cleanup SDK resources.

The draft departs from the recommendation in three places.

**Order of calls.** The skill's sequence is `initSdk`, then `addListener(EventType...)`, then `joinSession(joinConfig)`, then helper operations, then `leaveSession`, then cleanup. The draft has the second and third calls swapped, so `addListener(EventType...)` moves ahead of the join.

**Who signs the token.** According to the skill, the app joins through `joinSession(joinConfig)` with a JWT token that the backend has signed. Signing moves out of the app and onto the backend.

**The ending.** The skill closes an integration with `leaveSession` and then a cleanup of SDK resources. The draft omits that cleanup, so it is added as the final action.

In the revised plan, the app initializes, registers listeners, joins with the backend-signed token, uses helpers for media and features, reacts to event callbacks for UI and session state, leaves, and cleans up.